**Leaving a key out can remove a pin**

Omission is not neutral when a session overrides its agent's model in the Claude Managed Agents beta (header `managed-agents-2026-04-01`). Take an agent whose `model` object has a geo pin, and a session started like this:

```json
{
  "agent": {
    "type": "agent_with_overrides",
    "id": "agent_abc123",
    "model": { "id": "claude-opus-5-6" }
  },
  "environment_id": "env_abc123"
}
```

For this session the pin is gone. To keep it in force, the override's `model` object has to include `inference_geo`, which is applied when it appears there.